A developer runs a Claude project for her fantasy game's lore, and details of the invented kingdom keep surfacing in her everyday chats. Project memory explains it. Each Claude project has its own memory. Inside a project, Claude uses that project's memory alongside memory from chats outside of projects, but not memory from other projects. New memory is saved to the project, and if she has memory turned on, Claude can reference it in chats outside of projects too.

To keep the game's lore fully separate, she opens the project's page and turns off **Use account memory** under Memory. Her other projects need no change on this account, since Claude doesn't use one project's memory while working in another.